# Troubleshooting the `forward_bugs_to_engineering` Action

These entries cover the bug-forwarding example template, written in TypeScript, from the email-agent demo in the anthropics/claude-agent-sdk-demos repository. Its `handler` function emails a customer bug report to engineering and returns an `ActionResult` with `success` and `message` fields.

**The result says "Bug report email not found".** The lookup returned nothing for the `emailId` parameter. The handler stops at this point, before any analysis, forwarding or labeling, so check the ID.

```typescript
const email = await context.emailAPI.getEmailById(emailId);

if (!email) {
  return { success: false, message: "Bug report email not found" };
}
```

**The result starts with "Failed to forward bug report:".** A step inside the try block threw an error. The catch block does not rethrow it. It writes an error-level log entry and returns a failure whose text includes `error.message`.

```typescript
} catch (error) {
  context.log(`Failed to forward bug report: ${error}`, "error");
  return { success: false, message: `Failed to forward bug report: ${error.message}` };
}
```

**It is unclear whether a report already went out.** Look for the `FORWARDED_TO_ENG` label on the original email. The handler calls `await context.addLabel(emailId, "FORWARDED_TO_ENG")` once the forward has been sent. Because labeling comes second, an error thrown by `addLabel` yields a failure result even though the email was already sent.

**Engineers see "Reproducible: Unknown".** The optional `reproducible` parameter defaults to false, and the body prints "Yes" for true and "Unknown" for anything else. Passing false explicitly also prints "Unknown", because this template has no "No" wording.

**Nothing changed in Linear or Slack.** This is expected. The forwarded email carries the priority, feature, reproducibility, reporter, report date, AI analysis and the original subject and body, and it ends by asking people to update the Linear ticket and tag in `#eng-bugs`. The handler makes no call to either service.